Project IDs go in and project numbers come out when you link Google Cloud projects in Anthropic's Verification Portal. The **Link account** flow takes the project ID, not the project number. After you click **Verify** and **Done**, the portal lists the project by its project number instead. The identifier on display therefore differs from the one you typed, and that difference is expected for a linked Google Cloud project.